Marcus gave his Claude Code orchestrator the address of a self-hosted Agent Proxy, but the runners it starts don't have that address configured.

The Claude Code self-hosted orchestrator (public beta, Team and Enterprise plans) delivers Agent Proxy settings to the `spawn-runner` hook as environment variables. The hook, which starts the runners, must then set each variable on every runner it launches. Marcus's hook skipped that step.

- `--agent-proxy-url <url>` reaches the hook as `SELF_HOSTED_RUNNER_AGENT_PROXY_URL`. The flag takes precedence over that variable in the orchestrator's own environment, and the orchestrator exits at start if the URL is unusable.
- `--no-agent-proxy-session-tokens` is off by default and has the started runners register directly. The hook receives it as `SELF_HOSTED_RUNNER_NO_AGENT_PROXY_SESSION_TOKENS`.

Marcus edits the hook to copy whichever of these variables it receives into each new runner's environment.